**Q: If I change one session's tools with `sessions.update()`, does that edit the agent for everybody? And could I swap the vault in the same call? This is Claude Managed Agents.**

No to both. `sessions.update()` can replace `agent.tools` and `agent.mcp_servers`, and the result is a session-local override: it applies to that session, and the agent object stays as it was. The session has to be `idle` when you make the change. The fields are replaced, so send the complete lists that you want the session to have.

The vault can't be swapped this way. `vault_ids`, which attaches the vaults holding MCP credentials, is create-only and is set when the session is created.